Each workout plan from a Claude API fitness coach ships in two forms, a web page and a printable handout. To judge the layouts after an eval round, the developer juggles a browser tab and a document reader alongside the report.

The full viewer in the `/claude-api hillclimb` workflow can display both beside the conversation. The runner saves the files under the round's directory and lists them on the trace turn that produced them, using paths relative to the flow root:

```json
{"role":"assistant","content":"...","attachments":[{"kind":"html","ref":"v3/out/plan_9.html"},{"kind":"pdf","ref":"v3/out/plan_9.pdf"}]}
```

An `html` attachment appears in a sandboxed, scrollable iframe, and a `pdf` attachment opens in the browser's native viewer. Each has a Hide/Show toggle. Files larger than about 2 MB aren't inlined into `report.html` and stay as download links, and the lite report renders neither kind.